The Claude Team plan for scientists is meant for small research groups whose institutions don't have an enterprise agreement in place. A group whose university may already have a Claude Enterprise agreement should check with the institution first. If the campus does have a Claude agreement, the group should contact its account administrator. Institutions interested in Claude Enterprise can reach Anthropic at claude.com/contact-sales.